**Does a patch across three files break the rule?**

Suppose failures in an eval of a Claude-powered app all seem to stem from one cause, such as an unclear description of when a tool applies, and fixing it means edits in three files. That patch is acceptable in a single hill-climbing round, because all three edits serve the same theory about the failures. Three edits with three separate motives would not be. The limit falls on explanations tested, which is what the rule "one idea per round" means.